**Fixing a missing-workspace error in any SDK language**

An error about an absent workspace means the beta SDK client for Claude Models on Google Cloud (Anthropic managed) found no workspace ID and no base URL. Routes under `/v1/organizations/`, `/v1/user_profiles` and `/v1/compliance/` work without the ID, but other routes need it. Export `ANTHROPIC_GOOGLE_CLOUD_WORKSPACE_ID`, or pass the value when creating the client, which takes priority over the variable. Use `GoogleCloudClientOptions.WorkspaceId` in C#, `.workspace_id()` in Rust, `.workspaceId()` in Java, `WorkspaceID` in Go, `workspaceId` in PHP or TypeScript, and `workspace_id` in Python.